**A nested `EBWebView` may be readable in the srt sandbox**

`Programs\Vendor\App\EBWebView` can be read by sandboxed commands when `Programs\Vendor\App` is granted whole, because the embedded browser rules reach only `EBWebView` and `<exe>.WebView2\EBWebView` directly in an application's directory under `%LOCALAPPDATA%\Programs` and `WinGet\Packages`. Paths that are matched stay protected even after being deleted and recreated or swapped by a rename, since none of them is ever placed under a directory granted whole. Both behaviours come from the exclusion list of the user-profile read grant in Anthropic Sandbox Runtime on Windows (alpha).